A ticketing startup has a Ruby back office and a PHP storefront, and both ask the Claude API to write event descriptions. The lead wants each to treat a wrong model name, throttling and everything else as three separate outcomes, in the same order.

Both Anthropic SDKs support a chain of typed exceptions running from specific to general. In Ruby:

```ruby
rescue Anthropic::Errors::NotFoundError   # 404
  # ...
rescue Anthropic::Errors::RateLimitError  # 429
  # ...
rescue Anthropic::Errors::APIStatusError  # base class
  # ...
```

In PHP, with classes from the `Anthropic\Core\Exceptions` namespace:

```php
catch (NotFoundException $e) { /* 404 */ }
catch (RateLimitException $e) { /* 429 */ }
catch (APIStatusException $e) { /* base class */ }
```

The base class goes last in each language so that 404 and 429 reach their own clauses. Ruby names end in `Error` and need the full `Anthropic::Errors::` prefix, while PHP names end in `Exception`.